**I'm new to picking models. Is there a rule of thumb for when Claude Fable 5 is worth using over something cheaper?**

Nate Schmidt, who evaluates models at Cursor, offered one in Anthropic's July 2026 customer story. His rule for choosing Claude Fable 5 over cheaper, less intelligent models turns on how well you understand the route to the solution: "If you have a good sense of what the path from A to B looks like, you might not need Fable. If you're at A and you have no idea where B is, Fable is an excellent choice." He added that when he wants to build something the right way, Fable is the first model he thinks of.